**Is write access needed to inspect a plugin's code?**

*Our reviewer has a read-only key. A version was held back after its content scan, and she wants to see what's inside. I assume that's locked to her?*

She can fetch it. In the Claude Enterprise Plugins API, `GET /v1/organizations/plugins/{plugin_id}/versions/{version}/content` requires only the `read:plugins` scope on an Enterprise Admin API key. The response is the version's files as the stored `.zip` archive, sent with `Content-Type: application/zip`.

The content-scan result does not gate the download. The archive is returned whatever the scan concluded, so admins can examine versions that are withheld from members. She must pass the actual version ID in `{version}`, since this endpoint does not take `latest`.